**`IMeetingAudioController`**

`IMeetingAudioController` is the audio controller interface of the Zoom Windows Meeting SDK. The partner-built Zoom plugin's architecture guide lists four of its pure virtual methods, each returning an `SDKError`. `SetEvent` registers an `IMeetingAudioCtrlEvent` listener, `JoinVoip` connects to VoIP audio, `MuteAudio` mutes a user ID with an `allowUnmuteBySelf` flag that defaults to `true`, and `UnMuteAudio` unmutes a user ID. The interface has more control methods beyond these four.

```cpp
virtual SDKError SetEvent(IMeetingAudioCtrlEvent* pEvent) = 0;
virtual SDKError JoinVoip() = 0;
virtual SDKError MuteAudio(unsigned int userid, bool allowUnmuteBySelf = true) = 0;
virtual SDKError UnMuteAudio(unsigned int userid) = 0;
```